**Recipe: restating a style rule right after Claude summarizes**

*Goal.* A Python SDK app on Claude Opus 5.6 wants a reminder message to follow each summary produced by threshold compaction, the Claude Messages API beta that replaces older context with a `compaction` block.

*Why the bare edit is not enough.* `{"type": "compact_20260112"}` fires at 150,000 input tokens, uses the model's default summarization prompt because `instructions` is `null`, and continues straight into the reply because `pause_after_compaction` is `false`. Setting that flag to `True` opens a point where the app can add content blocks, whether preserved recent messages or instruction-oriented ones.

```python
def send(edit):
    return client.beta.messages.create(
        betas=["compact-2026-01-12"],
        model="claude-opus-5-6",
        max_tokens=16000,
        messages=messages,
        context_management={"edits": [edit]},
    )

response = send({"type": "compact_20260112", "pause_after_compaction": True})
block = next((b for b in response.content if b.type == "compaction"), None)

if block is not None and block.content is not None:
    messages.append({"role": "assistant", "content": response.content})
    messages.append({"role": "user", "content": "Keep using the existing CSS class names."})
    response = send({"type": "compact_20260112"})
```

*What happens.* A successful pause returns stop reason `compaction` and the `compaction` block alone, with no answer yet. The code stores that content as an assistant message, adds the reminder, and makes a second call to get Claude's reply.

*Cautions.* The recipe finds the pause by its block because testing `response.stop_reason == "compaction"` would skip a summary blocked by safeguards, which reports `refusal`. When the block exists but its `content` is `None`, the `if` body is skipped and `messages` stays untouched. The app needs a separate branch for that outcome, and it should continue with those original messages.